**Session start and end for Chat and Cowork unified**

A session, as the Claude Enterprise Analytics API redefined it on November 20, 2026 for chats in Chat and Cowork unified, is bounded by one UTC day. It starts the first time that day Claude successfully runs a Bash command, creates a file, or edits a file in the chat, and it ends when the day ends. The rule reached chats gradually, and existing chats could change later than new ones. The API did not show which rule a chat followed.